`strictKnownMarketplaces`, `allowManagedHooksOnly` and `allowManagedPermissionRulesOnly` are Claude Code settings properties that only take effect if they are specified in enterprise settings. The README of the `examples/settings` folder in the anthropics/claude-code repository names these three as examples of such properties. The example settings files in that folder may be applied at any level of Claude Code's settings hierarchy, but properties of this kind depend on being placed at the enterprise level.